**Concerned about personal data in a Claude response?**

Anyone worried that their personal data has been included in something Claude wrote can get in touch with Anthropic about it. The option exists alongside preventive work, since Anthropic applies techniques that can make it less likely for Claude to reproduce data from the material used in training. Raising such a concern is covered by Anthropic's Privacy Center guidance on privacy rights requests relating to training data, which is written for consumer plans such as Free, Pro and Max.